The `<system-note>` and `<session-context>` tags, which Anthropic uses around some text it adds for Claude in Claude Tag and the new projects experience, do not identify an author. Any person can type the same tags into a message. For that reason, a Claude Enterprise organization scanning or reviewing a Compliance API transcript should examine the text between the tags along with the rest of the message.